**Briefing: the video-sdk/windows skill in the Zoom plugin for Claude**

Anthropic's knowledge-work-plugins repository on GitHub contains a partner-built Zoom plugin, a Claude plugin for planning, building and debugging Zoom integrations. One of its skills, named `video-sdk/windows`, gives guidance for C++ development with the Zoom Video SDK for Windows. The skill's front matter sets `user-invocable: false` and lists five triggers: "video sdk windows", "windows video sdk", "video sdk raw data windows", "windows custom video" and "c++ video sdk".

The skill describes the SDK as a C++ library with these capabilities:

- **Sessions:** joining and leaving, plus subsessions, which provide breakout room support.
- **Raw media:** capturing raw video frames (YUV420) and raw audio (PCM), and injecting custom audio or video into a session.
- **Sharing:** sharing a screen or a custom share source, annotating screen shares, and using a collaborative whiteboard.
- **Output:** recording to the Zoom cloud and live streaming to RTMP endpoints such as YouTube.
- **Communication:** in-session chat, command channels and live transcription, meaning real-time speech-to-text.
- **.NET:** C# integration by way of a C++/CLI wrapper.

For developers who are new to the Video SDK, the skill sets out a reading path of four guides. First comes the SDK Architecture Pattern, described as a universal 3-step pattern for any feature. Second is the Session Join Pattern, which holds complete working code to join a session. The third guide, Windows Message Loop, is marked critical and deals with callbacks that do not fire. The path ends with Video Rendering, which shows how to display video with the Canvas API.